**Code review: a Python handler for user profile webhook events**

This handler targets the user profile events of Claude API organization webhooks (beta). Anthropic doesn't send these events, so the author wrote it from the event format. `statuses` is the application's own dictionary.

```python
def handle(event, statuses):
    data = event["data"]
    if data["type"] == "user_profile.enforcement_action_opened":
        statuses[data["id"]] = "banned"
    elif data["type"] == "user_profile.enforcement_action_resolved":
        statuses[data["id"]] = "unrestricted"
```

**The opened branch guesses.** The payload carries IDs only, so it can't show whether the action is a ban or a restriction. Retrieve the profile named in `data.id` with `client.user_profiles.retrieve()` and read its state.

**Arrival order is trusted.** Events might come late or out of order, so a delayed opened event could overwrite a newer resolution. Anthropic sends an event only once the profile shows the change, which means a fresh retrieval reflects that change or a later one.

**The resolved branch assumes a single action.** After a resolution, that action leaves the profile's `enforcement_actions` list, but others may remain open. The `enforcement_status` field summarizes what is left.

A mapping from the retrieved status is safer:

```python
def effective_status(enforcement_status):
    if enforcement_status in ("banned", "restricted", "unrestricted"):
        return enforcement_status
    return "restricted"
```

It keeps `banned` (a ban is open), `restricted` (any other action is open) and `unrestricted` (none is open), and folds unknown values into `restricted`.

**Deletion isn't handled.** Deleting a profile ends its open actions with no resolved event, so an entry in `statuses` could stay `banned` indefinitely. A `404` on retrieval identifies a deleted profile.